What happens to the outputs and execution artifacts left behind after Claude runs a script that filters your tool results? They count as container data, which may be stored for a maximum of 30 days. The script runs in the same sandbox containers that the code execution tool uses. Programmatic tool calling, the name for this way of driving tools from code on Claude Platform, is therefore marked as not eligible for zero data retention (ZDR).